Oren staffs an IT help desk, and a ticket asks whose usage a particular Claude spending cap applies to. His lookup script searches for a user ID at the top level of the JSON and finds nothing.

With the Claude API's beta Get Spend Limit endpoint (`GET /v1/organizations/spend_limits/{spend_limit_id}`), that information sits inside `scope`. A spend limit caps metered spend for one scope and period, and in the example response `scope` is an object with its own `type` field. A limit scoped to a user looks like this:

```json
"scope": {
  "type": "user",
  "user_id": "user_01WxYzAbCdEfGhJkMnPqRsTu"
}
```

Oren's script should check that `scope.type` is `"user"` and then read `scope.user_id`.